**My `terraform apply` with the `anthropics/anthropic` provider errors out, and the terminal message is too short to diagnose. Can I capture more detail in a file?**

Yes. Set the `TF_LOG_PROVIDER` environment variable to `DEBUG` for that run and redirect standard error to a file:

```bash
TF_LOG_PROVIDER=DEBUG terraform apply 2> provider.log
```

The Anthropic Terraform provider then records every request that it sends and every response that it receives in `provider.log`, so you can find the call that failed.

Read through the file before you attach it to a ticket or post it in a chat. The provider's redaction is partial: it hides its own credentials and the fields that the schema marks as sensitive, but a secret can still remain elsewhere in the log.